When a presentation is going to executives or a board for review, the Claude marketplace plugin Presentations & Slides Design - Automations.app has a skill meant for the job. As the listing describes it, the resulting deck is kept concise and presents metrics focused on decisions, along with risks and follow-through. That skill goes by the identifier executive-board-update-deck.